The email attribute of the Claude SAML app in Google Workspace carries the address that Google sends to Claude at each single sign-on (SSO) login, and that address determines which Claude account the person enters. An existing Claude account's email address can't be changed. As a result, if an organization changes its email domain and Google begins sending the new addresses, users end up in new, empty Claude accounts.